**Over four in 10 workers unsure where to get advice**

More than four in 10 American workers said they did not know who to go to for good financial or retirement planning advice. Anthropic paired that number with an argument about capacity: if advisors save time on prep and paperwork, they can spend it on an existing client or on a new household they cannot yet serve. The number comes from EBRI's 2026 Retirement Confidence Survey, which Anthropic cited when launching Claude for Financial Advisors.